A team planning an iOS 27 feature that talks to Claude through `LanguageModelSession`, the session type of Apple's Foundation Models framework, should allow for API changes. The underlying server-side language model API first appeared in the OS 27 betas, and the Swift package built against it is listed as beta on the Claude API. For as long as the beta runs, APIs might change. That package is Claude for Foundation Models.